**Counting records is not counting tasks**

A courier company's adoption report treats every Claude conversation record as one finished piece of work. A developer who habitually wipes Claude Code's context between steps of the same refactor tops the chart by a wide margin.

The report draws on Compliance API local sessions, which cover work on users' machines in Claude Enterprise organizations. Each local session corresponds to exactly one client session ID. Opening a new conversation in the client creates a new session record, and so does clearing the context. One refactor with four context clears therefore produces five records.

Claude Science has a similar case: a conversation that continues across some app updates appears as two sessions. Both behaviors are expected and are not duplicates to remove. The report is accurate if it names the column "sessions" or counts distinct `user.id` values to show who is active.